The access-policies command of the claude-for-msft-365-install plugin, which helps an admin build allow and deny rules for the Claude for Office add-in, gives a recommendation about where to begin. It says new deployments should start with `access_policies`, the JSON list of statements that can carry conditions. It also says that `disabled_features`, the flat list that turns a feature off for everyone, remains supported for the simple flat case.